**I'm writing a route test for our connector. Which endpoint gets hit after Continue with Claude, and whose client ID belongs in the fixture?**

Claude sends the person's browser to your authorization endpoint and includes `idp_hint=claude`, the parameter that asks you to sign them in with Claude and skip your login form:

```text
https://auth.example.com/authorize?response_type=code&client_id=CLAUDE_CLIENT_ID&...&idp_hint=claude
```

For `CLAUDE_CLIENT_ID`, use the client ID that your own server uses for Claude. In this request Claude is the OAuth client asking your server for access, so the value identifies Claude to you. The client ID of the OAuth app that you set up in the Claude Console is a different value and doesn't go here. Parameters can change while signing in with Claude remains a Beta Service.